The Moda plugin for Claude, whose listing says it gives Claude a design canvas, includes twelve canvas tools:

```
canvas_apply_markup
canvas_create
canvas_delete
canvas_edit
canvas_edit_image
canvas_import_pages
canvas_list
canvas_read
canvas_screenshot
canvas_search
canvas_share
canvas_update
```

All twelve names begin with `canvas_`, and together they form the largest group in the tool list shown on Moda's page in the Claude marketplace, ahead of the four brand tools.